# Reopening a scheduling app after the servers restart

A youth soccer league builds its fixture lists with agents on self-hosted Claude Managed Agents. The upgrade to release 0.20.0 has finished without error messages, and the league coordinator is asking whether coaches can submit requests again. The developer also has a note to swap out a secret that was pasted into a group chat last week.

A quiet terminal is not the test. The check is to start a new session on the upgraded server and ask the agent to run a command. If that command runs, the upgrade works and clients can send messages again, so the coaches' app can be switched back on.

Changes that had to wait for the upgrade come after that. Replacing exposed secrets is one of them, so the developer handles the pasted secret once the test passes and traffic has resumed.